**Getting better results from the Candid connector**

*I've been typing things like "homelessness" into Claude with Candid turned on, the way I would in a search box. The results feel loose. How should I be asking?*

Three habits improve results from the Candid connector, which is in beta on paid Claude plans.

First, describe the work instead of giving only a keyword. "Organizations helping homeless youth find permanent housing" tells Claude much more than "homelessness."

Second, combine several filters in one request. "Healthcare nonprofits in Texas with Platinum transparency seals" sets a subject, a state, and a seal level, with Platinum being the level for the most comprehensive information.

Third, ask follow-up questions. Try "Are there similar organizations in other states?" or ask Claude to tell you more about one organization by name.